For the Claude sign-in button, Anthropic gives a location and a legal reference. The location is next to the application's other sign-in options. The reference is the Linked Identity Terms at https://www.anthropic.com/legal/linked-identity-terms, which say how the Claude name and logo may be used. The button belongs to Claude Platform OAuth, a Beta Service whose endpoints, parameters and behavior can change and which might not be suitable for production use.